**I just came across the Kotlin LSP plugin for Claude. I'm guessing it bundles a bunch of skills, one per feature, and only handles regular .kt files. Is that right?**

No on both points. The Kotlin LSP plugin in the Claude marketplace includes a single skill, named `kotlin-lsp`, and that skill covers both `.kt` and `.kts` files. It relies on kotlin-language-server to supply real-time Kotlin code intelligence, and all of the features come through it: instant error detection, go-to-definition, find-references, and type info. The skill's description also names phrases that trigger it, and one of them is "kotlin lsp".